The probe-sdk skill, the Zoom Probe SDK reference in the partner-built Zoom plugin for Claude, chains with other skills of the plugin in three ways. For a meeting pre-join gate it chains with the meeting-sdk web skill. For a video session readiness gate it chains with the video-sdk web skill. A backend for telemetry or report ingestion calls for two skills together, rivet-sdk and rest-api.